# Worked Example: An Onboarding That Pauses and Resumes

This illustration follows a user onboarding a new entity with the `tres-onboarding` skill from the TRES Finance plugin for Claude Code. The skill's eight steps each invoke a dedicated sub-skill, and Steps 1 through 5 are already finished.

**At Step 6.** Claude invokes `tres-export-3rd-party-contacts`. The user receives an XLSX workbook listing all the unidentified external addresses found in the entity's transactions. Each one needs a label saying who it belongs to, so the user stops to work on the file offline. Steps 6 and 7 are where the skill especially expects pauses, and it has Claude keep track of which step was last completed.

**On returning.** The user types "continue onboarding". A question such as "where were we with onboarding [entity]?" would serve as well. Step 6 was the last one completed, so the next incomplete step is Step 7.

**At Step 7.** `tres-import-contacts` reads the labeled file and adds its address-to-name mappings to the TRES address book.

**At Step 8.** This entity has no high-volume wallets, so the user skips rollup rules. Any irrelevant step may be skipped in this way, as Step 3 can be when there are no EVM wallets, or Steps 6-7 when contacts are not needed right now. Claude's instruction is to respect the choice.

**At the end.** With all steps done or skipped, Claude is told to give a summary. It covers the wallets uploaded and their networks, on-chain data collection, balance validation with any outstanding issues, reconciliation status, the cost basis strategy, contacts exported and imported, and rollup rules set up.